**Why a mod should save to `$.store` on every change**

Consider a Claude Code mod whose button raises a count in `$.state` without also saving it to the persistent `$.store`. When the module reloads, such as after an edit during development, the mod's loader copies the older stored number over the newer one. Calling `$.store.set` with each change prevents the store from lagging. The overwrite happens because the hook that calls the loader runs before the first prompt and then again after every reload. That hook handles the `session.start` event.